`role: "system"` messages, `clear_at`, `tool_addition` and `tool_removal` are the identifiers used for mid-conversation system messages and tool changes on the Claude API. They matter for preserved thinking on models such as Claude Fable 5.2, where each `thinking` block's `signature` records the top-level `system` prompt and the set of `tools`, so rewriting either one later counts as an edit. Defining a tool inside a message belongs to the same feature area but is a beta, `inline-tools-2026-09-15`.